Work order WO-88412 was closed with no output, yet NCR-2026-0141 found bad parts from it. In this example, a one-sided (class 6) record carrying `contradicted_by` becomes an exception, "one-sided, contradicted by NCR-2026-0141", although class 6 otherwise sits under "Checked, nothing wrong". The remaining mismatch classes are routed by number too: 1, 2, 3, 4, 5 and 8 count as exceptions or problems, while 7, the date-window gap, stays a coverage line in the freshness banner. A record's type and dates decide its class, never a familiar part number. This routing is specified in `daily-production-report`, from Anthropic's Claude for Manufacturing plugin.